`if len(toolResults) == 0 { break }` handles an uncommon outcome of the Claude Messages API: a response whose stop reason is `tool_use` but whose content includes no tool call. In a manual Go SDK loop, `toolResults` is the slice of `tool_result` blocks gathered while walking the response. The check belongs just above the line that appends them to the history, so that a user message with no content is never sent.

```go
if len(toolResults) == 0 {
    break
}
messages = append(messages, anthropic.NewUserMessage(toolResults...))
```